**Q: Quickest curl command to list my files on the Claude API?**

Send a GET request to `https://api.anthropic.com/v1/files`, the List Files endpoint of the Claude API's beta Files API:

```bash
curl https://api.anthropic.com/v1/files \
    -H 'anthropic-version: 2026-10-21' \
    -H "Authorization: Bearer $ANTHROPIC_API_KEY"
```

The first header sets the version to `2026-10-21`, and the second passes your API key, read from the `ANTHROPIC_API_KEY` environment variable, as a bearer token. With no query parameters, the response holds up to 20 file metadata objects in `data`, plus a `next_page` cursor that is null when nothing more remains. This command targets Anthropic's own host; Claude Platform on AWS, Google Cloud (Anthropic managed) and Microsoft Foundry use different URLs and credentials.